Aisha, a product manager, has settled on the headings for a decision doc and wants a shared skeleton that she and Claude can both fill in.

The doc-coauthoring skill from Anthropic's anthropics/skills GitHub repository, a workflow that Claude follows for writing documents, calls for such a scaffold once the structure is agreed. The scaffold holds all section headers with brief placeholder text such as "[To be written]" or "[Content here]".

How Claude makes it depends on what is available. With access to artifacts, the skill tells Claude to use `create_file` to create an artifact and to provide its link, which gives both Claude and the user something to work from. Without artifact access, Claude creates an appropriately named markdown file in the working directory, such as `decision-doc.md` or `technical-spec.md`, and confirms the filename. Either way, Claude then tells Aisha it's time to fill in each section.